**Orchestrator (self-hosted Agent Proxy setup)**

The orchestrator is an optional, recommended part of a Claude Code setup with a self-hosted Agent Proxy. It has your environment secret, the credential that registers runners, which are the pods, VMs, or containers that take sessions. For each session that's queued with no runner available, it starts a runner. The secret stays off the runners when each one starts on a different host from the orchestrator.